A project manager planning a phased rollout wonders how soon a supplier assistant might move beyond its first group of users. The dates in Anthropic's case study on Lotte Homeshopping, a Korean home shopping operator, give one timeline. The company launched Moni, its AI assistant powered by Claude, in October 2024, and at first it focused on fashion partners. As of January 2025, Lotte Homeshopping had expanded Moni to additional product categories, including home appliances and discretionary items. The case study presents the expansion as building on success with fashion partners, where a survey showed shorter launch timelines and higher satisfaction.